The `clearance` skill belongs to the IP Counsel plugin (`ip-legal`) in Anthropic's GitHub repository anthropics/claude-for-legal. It performs a trademark clearance first pass made of two parts: a knockout check, which looks for problems intrinsic to the proposed mark, and a similar-marks check. What it produces is a flag list, not a clearance opinion. Its description states the limit directly: "This skill never concludes a mark is clear."